A developer who adds an MCP server to Claude Code in one project may open a second project and find that Claude has none of that server's tools. A teammate working in a clone of the first repository may see the same gap. Both outcomes follow from the default behavior: the server entry belongs to one person and one project. That default is called local scope, and it applies whenever `claude mcp add`, the single command for adding an MCP server, is run without the `--scope` option.